The tool runner in the Anthropic Python and TypeScript SDKs can run the agentic loop for the beta browser toolset, but the toolset doesn't depend on it. A developer who skips the runner takes on two jobs. The first is listing the driver instance, here named `browser`, in `tools`: as `browser` in Python, or as `browser.toJSON()` in TypeScript. The second is answering each member call, meaning a call to one browser action such as `navigate`, with the driver's `tool_result` method (TypeScript: `toolResult`). The hand-written loop must also stop running a turn's calls at the first failure.